**Checking what a Claude Code plugin contains and what it costs in tokens**

To learn which components a plugin includes and how many tokens it is projected to use in each session, Claude Code users got a dedicated command in version 2.1.139 (May 11, 2026): `claude plugin details <name>`. A plugin's LSP (Language Server Protocol) servers joined that listing on May 14, 2026, when 2.1.142 started showing them both there and in the `/plugin` details pane.